**`ANTHROPIC_*_BASE_URL` variables and gateway upstreams**

The `ANTHROPIC_*_BASE_URL` variables in the Claude apps gateway's environment are ignored by the gateway's Bedrock, Vertex and Foundry upstreams as of Claude Code 2.1.321. Setting them there no longer changes the endpoint that these three kinds of upstream use. An operator who needs another endpoint sets `base_url` on the upstream itself.